Each broken job in a Go subtitle-generation service shows up twice in the failure count: once when an error arrives and once when the job closes.

The two events describe one failure. In Claude Managed Agents (beta, header `managed-agents-2026-04-01`), with dynamic workflows turned on for the agent, a workflow run that ends in error gets `workflow_run.error` first, with the same error, and then `workflow_run.status_ended`.

The ended event is the one that says how the run finished. It includes `workflow_run_id` and `result`, and the `type` of that `result` gives the manner of ending. In Go and C#, the names are `WorkflowRunID`, `Result` and `Type`. The service can count finished runs from `workflow_run.status_ended` by `Result`'s `Type`, and use `WorkflowRunID` to attach the earlier error to the same record.